Friday's change window is booked, and an engineer at a wedding-planning app intends to detach the workspace's Amazon S3 bucket that evening. One item is unfinished: Anthropic has an open Safety Case on the workspace, and the engineer figures the reply can be uploaded on Monday.

With customer-owned storage in Enterprise Frontier Safeguards (EFS, in beta), that order is risky. A Safety Case is answered with a response file, and Anthropic might not read that file if the workspace's bucket was changed or removed first.

The safe sequence is to respond to every open Safety Case on the workspace, wait until each one closes, and only afterward change or remove the bucket. Sending the response is therefore not enough to proceed on Friday if the case is still open. The rule covers both swapping in a new bucket and taking the bucket off entirely.